**It looked fine in the preview**

Luca rewrote the prompt behind his bike-rental app's booking confirmations, tried one booking, and glanced at Claude's reply in a preview window that renders bold text nicely. He is tempted to ship it.

A better check for a revised Claude Platform prompt has two steps. First, send the new prompt with several inputs from the app, such as a one-hour rental, a group booking and a week-long hire. Second, read each reply as raw text, so that every character the app would send is visible.

While reading, Luca looks for the faults he set out to fix: Markdown (asterisks for bold, hyphens for lists) that his app can't show, a bracketed blank that nobody fills in, or a detail his users shouldn't see.